Tailoring a plugin to an organization takes specific facts: configuration values such as workspace IDs, project names and team identifiers; team conventions such as naming, statuses and estimation scales; the organization's processes and workflows; and the tools and services it uses. Claude collects these from company-internal knowledge MCPs (chat, document and email connections), keeping to what the customization scope makes relevant, and can consult `references/search-strategies.md` for query patterns by category. This gathering step is Phase 1 of Anthropic's cowork-plugin-customizer skill in the cowork-plugin-management plugin.